**Troubleshooting: fallback counts come out too low (beta Messages API)**

*Symptom.* An application calling the beta Messages API (`POST /v1/messages`) counts the responses served by a fallback model by looking for content blocks of `type: "fallback"`. Some responses that a fallback model produced are missing from the count.

*Cause.* The `fallback` block is a boundary marker inside `content`, not a flag for which model served the response. It is emitted once for each hop (a handover from one model to the next) in which an earlier model ran in the current turn and declined. A turn without such a run-and-decline has no boundary, so it has no block.

*Fix.* Inspect `usage.iterations` instead. A `fallback_message` entry there is the signal that a fallback model served the response. Keep the `fallback` blocks for a different job, which is locating the handover points within the output.

*Related symptom.* A report that groups handovers by model name shows model strings in inconsistent forms.

*Cause.* The two sides of a `fallback` block follow different naming rules. `to.model`, the fallback model that writes the content after the block, is always a canonical id. `from.model`, the model that declined, depends on the hop. When the declining model is the one requested, the value repeats the top-level `model` string from the request, which may be an alias or a canonical id. When the declining model is itself a fallback model, the value is that model's canonical id.

*Fix.* Do not assume `from.model` is canonical. Compare it with the `model` string that the request sent to recognize the hop where the requested model declined.